`limit=1` on the Claude API's beta List Workspaces For Service Account endpoint does not always produce exactly one result. The first page of this request may return up to 2 entries:

```
GET /v1/organizations/service_accounts/{service_account_id}/workspaces?limit=1
```

The two entries are the implicit default-workspace membership (marked `implicit: true`, returned when the service account has no explicit default-workspace membership) and one explicit membership. The extra entry is included so that a pagination cursor can be derived.